A regional sales manager spends most afternoons traveling between customer sites. She has a habit of handing Claude a long account-review job at her desk, and she wishes she could see how it is going from her phone in a taxi, or kick off another job from a web browser later in the day.

Running Claude Cowork in the cloud addresses this. Cowork is the mode of the Claude desktop app in which Claude plans and carries out a delegated task and delivers the finished output. It can also run in the cloud, which lets users start tasks and check on them from the web and from the Claude mobile app. Two conditions apply: Cowork in the cloud is in beta, and it is available only on eligible plans. She needs to be on an eligible plan before she can work this way.